When commands in Claude Code's Bash sandbox keep prompting for a domain you are happy to permit, pre-allow it in `sandbox.network.allowedDomains`. For the reverse case, where an allowed wildcard covers a domain you want shut out, add that domain to `sandbox.network.deniedDomains`, which blocks it despite the wildcard. Both belong to `sandbox.network`, the setting that governs the hosts, ports and sockets sandboxed commands can reach. User, project, local and managed settings files all accept these keys.